Last quarter a consultant received a finished presentation on a client's rivals, found that an early slide was wrong, and had to redo the rest. This time he wants to catch structural mistakes before anything is built.

Phase 2 of the competitive-analysis skill in Anthropic's anthropics/financial-services repository is designed for that. It tells Claude not to create slides until the user approves an outline made of slide titles and one-line content notes. A competitive deck is 10-20 slides of interlocking content, so rebuilding is expensive and the outline is the cheap point to iterate. The skill suggests the `ask_user_question` tool for structural decisions, which it calls taste calls that the user likely has an opinion on: the positioning visualization (2×2 matrix, radar or tier diagram) and the grouping of competitors (by business model, segment or posture).